A translation desk at a subtitle studio needs drafts sooner on release days. The team has already tuned caching, streaming and the output shape. A smaller model was considered, but editors won't accept weaker translations, and there is budget to spend.

Fast mode on the Claude API fits this case. It is set with the `speed` field on a request. It runs the same model, so it buys speed with dollars rather than capability. That makes it the first of the tradeoff levers, the changes that exchange dollars, capability or answers for seconds. The others are effort, model choice, turning thinking off, and limits on the longest task.

Before adopting it, read the current fast mode documentation for what it speeds up, its rate limits, pricing and incompatible features. Then measure it on the studio's own workload and eval, counting its cost against the team's cost limit.